# How to send and view screen shares with the Zoom Video SDK for Web

These steps follow the Video SDK for Web reference in the partner-built Zoom plugin (anthropics/knowledge-work-plugins). The `stream` object is the media stream returned by `client.getMediaStream()`. It is the same object that handles local video and audio, through awaited calls to `startVideo()`, `stopVideo()`, `startAudio()`, `muteAudio()` and `unmuteAudio()`.

**1. Find out which element to use.** Call `stream.isStartShareScreenWithVideoElement()` before sending or viewing. A true result means a video element; otherwise use a canvas element.

**2. Cast video elements in TypeScript.** The SDK's types expect `HTMLCanvasElement` even when you pass a video element, so write `video as unknown as HTMLCanvasElement`.

**3. Start and stop your own share.**

```typescript
if (stream.isStartShareScreenWithVideoElement()) {
  const video = document.getElementById('share-video');
  await stream.startShareScreen(video as unknown as HTMLCanvasElement);
} else {
  const canvas = document.getElementById('share-canvas');
  await stream.startShareScreen(canvas);
}

// Later
await stream.stopShareScreen();
```

**4. Display someone else's share.** Listen for `active-share-change`. When `payload.state` is 'Active', wait briefly so the DOM element exists, then start the view for the sharer's `userId`. The plugin's example waits 100 ms. When the state is 'Inactive', stop the view.

```typescript
client.on('active-share-change', async (payload) => {
  const stream = client.getMediaStream();
  if (payload.state === 'Active') {
    await new Promise(resolve => setTimeout(resolve, 100));
    if (stream.isStartShareScreenWithVideoElement()) {
      const video = document.getElementById('share-video');
      await stream.startShareView(video as unknown as HTMLCanvasElement, payload.userId);
    } else {
      const canvas = document.getElementById('share-canvas');
      await stream.startShareView(canvas, payload.userId);
    }
  } else if (payload.state === 'Inactive') {
    await stream.stopShareView();
  }
});
```

The method names pair up by direction: `startShareScreen` and `stopShareScreen` are for sending, while `startShareView` and `stopShareView` are for receiving.